A coffee wholesaler's ordering assistant runs on the Claude API, and its developer logs the storage bucket's reported health each morning. Four log lines in a row are identical, timestamp included.

The bucket is customer-owned storage, which Anthropic checks once a day, and the timestamp is `status.last_checked_at`. When it stops moving, the daily check is reaching no result. `status.healthy` then keeps its old value, so a `true` logged today only describes the last check that reached a result.

Organization webhooks (beta) won't reliably fill the gap. The developer might miss both `external_storage.failed` and `external_storage.recovered` until a check reaches a result again, so this case needs a check of the team's own. A removed or changed IAM role can cause it, which makes the roles that give Anthropic access the place to look. The morning job can also raise an alert whenever `status.last_checked_at` hasn't advanced.